**A route value with something after the port**

This entry is rejected when the proxy loads its configuration, since `/api` is a path:

```yaml
routes:
  wiki: http://10.0.0.40:7000/api
```

The fix is `http://10.0.0.40:7000`, keeping the scheme, the host and the port, which may not be dropped. Request paths are forwarded to the upstream MCP server unchanged. In MCP tunnels on Claude Platform (research preview), the message that reports the mistake is `invalid upstream (must be scheme://host:port)`.